**Q: What is `chat_cowork_unified_metrics`, and why is it missing from my List User Activity response?**

Chat and Cowork unified means Cowork's features inside claude.ai chat. In responses from `GET /v1/organizations/analytics/users` (a beta Claude API endpoint for Claude Enterprise organizations, called with a `read:analytics` key), the optional `chat_cowork_unified_metrics` field holds activity recorded while the member had that mode turned on. It has two parts: `chat` for chat activity and `sessions` for Cowork activity.

The field is omitted from the response where Chat and Cowork unified is not available, which explains a missing key. Its type also allows null, so handle both cases. The matching `order_by` values, such as `chat_cowork_unified_metrics.chat.message_count`, can be used only where Chat and Cowork unified is available.